An editor at a healthcare software company keeps fixing word choices and needs to tell a required word from a merely favored one, and a discouraged word from a banned one. The Terminology Guide in the guideline template of Tribe AI's Brand Voice plugin for Claude Cowork sorts terms into four tiers, each a table with its own columns:

- **Must-Use Terms**: the term, its usage, what it replaces ("Instead Of") and an example sentence.
- **Preferred Terms**: the term, usage guidance and an example sentence.
- **Avoid These Terms**: the term, the reason to avoid it and an alternative.
- **Never-Use Terms**: the term and the reason it is prohibited.

When a writer uses a word from the Avoid table, the editor finds a substitute in the same row. The Never-Use table lists only the reason for the prohibition.